**Plan mode for complex Claude Code tasks**

Plan mode in Claude Code has Claude explore the codebase and propose an approach for your approval. Start complex tasks in it before implementation begins. The benefit is cost as well as direction: if the initial approach is wrong, you find out at the proposal stage, which prevents expensive re-work and the wasted tokens that come from going down the wrong path.